**A guess in the handoff notes for a comic shop app**

A freelancer is handing a comic book shop's pricing assistant to the shop's new in-house developer. The assistant relies on an uploaded package of grading instructions and listing templates. In the handoff notes the freelancer has written, from memory, "probably experimental, probably nothing stored."

Both guesses are wrong. The package is an Agent Skill, a module of instructions, metadata, and optional resources that extends Claude's functionality on Claude Platform. The status of Agent Skills is stable. The feature is not eligible for zero data retention (ZDR), and Skill data is retained according to standard policy.

A corrected handoff note needs three lines:

* Status of Agent Skills: stable
* ZDR eligibility: not eligible
* Skill data: retained according to standard policy